**Why Claude still posts a report set up by someone who is gone**

A teammate's Slack account gets deactivated, yet the daily summary they asked Claude for keeps showing up in the channel. That is expected. The same thing happens if they had merely left the channel or had been removed from the Claude organization. If the team no longer wants the posts, any remaining channel member may ask Claude to disable the job. This persistence applies to Claude Tag routines set up in a channel, not to ones created in a one-to-one DM with Claude, which end when their owner is removed from the Claude organization.